### Same cap for every `bucket_width`?

*I assumed Claude's organization usage report had a single row limit regardless of interval. True?*

No, the limit depends on the interval. On `/v1/organizations/usage_report/messages`, the usage endpoint of the legacy Usage and Cost API, `bucket_width` selects the fixed time interval that usage is aggregated into. Each interval is one bucket, and each width has its own default and maximum:

| `bucket_width` | Default limit | Maximum limit |
| --- | --- | --- |
| `1m` | 60 buckets | 1,440 buckets |
| `1h` | 24 buckets | 168 buckets |
| `1d` | 7 buckets | 31 buckets |

Put as time spans, the maximums cover 24 hours of minutes, 7 days of hours, or 31 days. This API is supported for Claude Console organizations and needs Admin API credentials.